After switching off pre-release capabilities for her team, a gateway operator still finds beta values in Claude Code's requests and suspects the setting failed.

It probably worked. `CLAUDE_CODE_DISABLE_EXPERIMENTAL_BETAS=1` doesn't strip every `anthropic-beta` value. What Claude Code leaves in place includes:

* The `anthropic-beta` values for extended context, interleaved thinking and effort
* The top-level `output_config.effort` field
* The adaptive reasoning `thinking` field, which has no beta header
* `role: "system"` entries carrying mid-conversation system messages
* The OAuth `anthropic-beta` value that subscription authentication requires
* Header values and body fields that developers add through `ANTHROPIC_BETAS` or `CLAUDE_CODE_EXTRA_BODY`
* The `anthropic-beta` value and `safeguards` field for auto mode's server-side classifier review, in sessions where that review stays on, such as when `/status` shows **Auto mode server** as `Enabled`

She can compare her LLM gateway's log against this list.